A solo founder making a language-tutoring app is stuck on three small things in his Neon project: checking how sign-in is currently set up, finding the right page of documentation, and working out what he can filter on in the logs.

The Neon connector for Claude has tools named for each area. On the auth side, its list includes configure_neon_auth and get_neon_auth_config. Documentation is covered by list_docs_resources and get_doc_resource. For logs, the names are list_log_fields and list_log_field_values, and a tool called fetch is listed as well. They line up with what the marketplace listing says the connector does: provision Auth, search Neon docs, and query logs from Serverless Functions and Object Storage for debugging. The founder connects with OAuth, chooses read-only or full access, and asks in natural language, reviewing and authorizing actions before they execute.